Lena is reviewing a pull request for a community choir's React Native app. To save time, the author has pasted Zoom's secret value into the app's code and creates the sign-in token on the phone. She needs to decide whether to approve it.

The `zoom-meeting-sdk-react-native` skill rules this out. The skill, part of the partner-built Zoom plugin in Anthropic's repository anthropics/knowledge-work-plugins, has this line among its Critical Notes: "Keep JWT generation on backend, never embed SDK secret in app."

The JWT is the token that the Zoom Meeting SDK join pattern uses together with a `meetingNumber` and a password. Lena should ask the author to remove the SDK secret from the app and move JWT generation to the backend. The skill's `concepts/auth-and-token-model.md` covers the auth and token model, and the related `zoom-oauth` skill covers auth flow and token management.